Ad budget can go to keywords, ad sets, placements and ASINs (Amazon's product identifiers) that spend money yet produce no conversions. Finding those items, and flagging any sudden change in cost or conversion rate, is the purpose of the wasted-spend audits described in the Claude marketplace listing for the Adspirer Ads & Performance Marketing Agent plugin.